**Q: I'm building a little inventory sheet of our Claude plugin marketplaces and need to pick columns. What does the API tell me about each one?**

Every item in the `data` array returned by List Plugin Marketplaces (`GET /v1/organizations/plugin_marketplaces` in the Claude API) has ten fields: `id`, `created_at`, `default_installation_preference`, `last_sync_ended_at`, `last_sync_read_sha`, `name`, `owner`, `source`, `sync_status` and `type`.

The `type` column would be constant, since its value is always `"plugin_marketplace"`. Plan for empty cells in four columns: `default_installation_preference` is null for a member's personal marketplace, the two `last_sync_` fields are null for marketplaces not synchronized from a repository, and `sync_status` is null until a synchronization is first attempted. The Plugins API is limited to Claude Enterprise organizations; Claude Platform (Claude Console) organizations and HIPAA-readiness-enabled organizations don't have it.